An entry like `plan_interest: {type: string}` is how one schema property looks when a Claude structured outputs request is typed as YAML instead of JSON. The model, messages and `output_config` all go between `<<'YAML'` and a closing `YAML` line:

```bash
ant messages create <<'YAML'
model: claude-opus-5-6
max_tokens: 1024
messages:
  - role: user
    content: John is interested in our Enterprise plan.
output_config:
  format:
    type: json_schema
    schema:
      type: object
      properties:
        plan_interest: {type: string}
      required: [plan_interest]
      additionalProperties: false
YAML
```

The `ant` CLI command that accepts such a heredoc as the Messages API body is `ant messages create`.